Most developers on Amara's mobile team are vim users, so as tech lead she committed a shortcut for leaving INSERT mode to the repository's `.claude/settings.json`, expecting everyone to pick it up on their next pull. Nobody's keys changed.

The setting she used, `vimInsertModeRemaps`, is one that Claude Code takes only from user settings or managed settings. A repository can't remap anyone's keystrokes, so the project file `.claude/settings.json` is the wrong place, and so is the local file `.claude/settings.local.json`.

Two routes work. Each developer can put the mapping in their own `~/.claude/settings.json`, or the organization can deploy it through managed settings:

```json
{
  "vimInsertModeRemaps": {
    "jj": "<Esc>"
  }
}
```

This maps the two-key sequence `jj` to Escape, and it takes effect only for people whose `editorMode` is `"vim"`.